Three servers carry a brewery's batch-tracking tools to Claude, and the on-call developer has to move them to a newly issued signing authority. She wants to know which machine to log in to and what must be installed before she starts.

The install is a Claude Enterprise MCP tunnel on Docker Compose, and setup has added a new certificate authority (CA) because the stored one was lost. The switch to that CA needs OpenSSL 3, since it begins with an `openssl verify` check. On Docker Compose, the work is done on the first host, with commands run in the install's deployment directory. The two added hosts receive a copy of the new server certificate afterward.

Had the brewery deployed with Helm, the switch would be done in the cluster, also with OpenSSL 3. Argo CD users follow the Helm instructions wherever their tool has none of its own.